**Q: My PHP worker lost its connection to a Claude Managed Agents session halfway through. If I just reopen the event stream, am I fine?**

Reopening alone isn't enough. A Managed Agents event stream only delivers events that occur after it opens, so a reconnect in the PHP SDK (version 1.0.0 or later, under `$client->beta`) combines two sources: the session's stored event history and the live stream.

List the past events first with `$client->beta->sessions->events->list($session->id)` and record each event's ID. Then tail the live events, meaning you read them as they arrive, and skip any whose ID you have already recorded. The same event can appear in both the history and the stream, and the recorded IDs keep your worker from handling it twice.